**As far as I know, Claude forgets everything between chats unless I write it down myself. Still true?**

Not if Claude's memory is turned on. With memory on, Claude takes notes on important things you share, and those notes are included in its context in every chat. Claude is the one writing them, which separates memory from global instructions, the always-on standing instructions that you author yourself.

Two points are worth keeping in mind. First, the note-taking depends on the setting: Claude writes these notes only if memory is turned on. Second, because the notes are present in every chat, they use some room in Claude's context window each time, just as the system prompt and your global instructions do.